**How do I see what rate limits my org has without asking someone? Is there an API call?**

Yes. The Claude API has an endpoint called List Organization Rate Limits, documented in the beta organization API reference. Send a `GET` request to `/v1/organizations/rate_limits` and the response lists the Messages API rate limits for your organization.

```bash
curl https://api.anthropic.com/v1/organizations/rate_limits \
    -H 'anthropic-version: 2026-10-21' \
    -H "Authorization: Bearer $ANTHROPIC_API_KEY"
```

The limits come back in the `data` array, with one entry per rate-limit group, and each entry holds the limiter values configured for that group.